`python -m compileall -q <scope>` is a required check after upgrading the `anthropic` Python SDK from 0.x to 1.x, and it must pass. Here `<scope>` stands for the directory or files being upgraded.

```bash
python -m compileall -q src/
```

A type checker such as `pyright` or `mypy` should also be run if the project has one configured. It is effective because nearly every call site missed during the upgrade is a type error on 1.x.